Helen founded an architecture studio and is the Primary Owner of its Claude Team organization. Her staff tell her they downloaded copies of their chats from their settings, yet the same page in her own account shows no such option. Nothing is broken. Primary Owners of a Claude Team or Enterprise organization don't see the "Export data" button in their personal settings.

A Primary Owner exports the whole organization's data instead, and does so from Organization settings > Data and privacy. That is where Helen should go. The button her staff use under Settings > Privacy is the member export, which covers a member's own chats and links to artifacts they own, and which appears once "Allow members to export their own data" is turned on.